`probable_standard` marks operation actuals in the claude-for-manufacturing consolidated dataset that may be the routing's standard time posted in place of the time actually taken. Flagged rows stay on the `operation_actuals` tab and are shown. They require a `confidence_reason` giving the arithmetic that set the flag: which work orders, which figures, how far apart. The `quote-build` skill never ranks them above a geometry-derived estimate, because, in the contract's words, "they may be the routing wearing a work order number."